Ivan is a solo wedding planner whose unread count climbs all day while he visits venues. He misses urgent messages among routine ones, and template replies do not sound like him.

The `inbox-manager` skill, part of the Small Business plugin for Claude, fits this problem. It sorts his inbox, tells him what needs his attention, and drafts replies in his voice. The tools it uses are Gmail, Google Calendar, Microsoft 365, Notion and Slack. Ivan can type `/` in the chat bar and pick the skill, or simply ask Claude in plain English to go through his inbox. Claude shows him the drafted replies before anything sends. The plugin requires a Pro, Max, Ultra, Team or Enterprise plan.